Lucía's newsroom agent connects to different tool servers per desk. The sports desk has a handful of tools, while the elections desk has hundreds. She has been keeping two configurations so that only the big desk loads tools on demand.

A single setting in the Claude Agent SDK covers both: `ENABLE_TOOL_SEARCH=auto`. Tool search is the feature that defers tool definitions until the agent searches for them. Under `auto`, it starts off and definitions load upfront, until the definitions it can defer reach 10% of the model's context window. At that point tool search activates. It can then stay on in the same conversation even if those definitions later fall below 10%.

In TypeScript, Lucía sets it in the `env` option of `query()`:

```typescript
options: {
  env: { ...process.env, ENABLE_TOOL_SEARCH: "auto" }
}
```

Unsupported models and platforms still load definitions upfront.